Claude Fable 5.2 belongs to the current Claude lineup and offers a 1M-token context window with 128K tokens of max output. Its adaptive thinking is always on, and the effort parameter defaults to `high` on the Claude API. Base pricing is $8 per million input tokens and $40 per million output tokens. The reliable knowledge cutoff of Claude Fable 5.2 is June 2026.